**Q: New to this. How do I actually begin a wireframe or a deck in Claude Desktop when we're set up on a third-party provider?**

There are two ways to start one yourself in the Design and Slides beta, announced November 19, 2026. You can open the Artifacts page in Claude Desktop, or you can type one of these commands:

```
/design
/slides
```

A wireframe is a kind of design, so it goes with `/design`, while `/slides` is for a slide deck. Claude can also choose either type on its own, without a command from you. All of this assumes Claude Desktop version 4.16336.0 or later, and an admin must have turned on Artifacts and then Design, Slides, or both, because the features are off by default.